Warp's terminal had hosted 10 million Claude Code sessions to date when Anthropic published its Warp case study. Claude Code is one of the coding agents that developers run inside Warp, which provides an environment for running it locally. The study put the ongoing pace at over 400,000 Claude Code sessions each week.